`other` is the fallback category in a Safety Case response for Enterprise Frontier Safeguards (EFS) on Amazon Bedrock. A Safety Case reports possible misuse that automated review found in Claude transcripts. When the bucket holder confirms it, the response sets `determination` to `violation` and fills `policy_categories` with the Case's own categories that were confirmed, four at most. `other` takes their place when none of them fits.